To have Claude split a project into pieces and keep several workers in sync, Claude Code uses one managing session, the lead, and worker sessions, the teammates. After they are set up, tasks get assigned and the resulting work gets reviewed. This arrangement is called an agent team, an experimental feature that is off by default.